After a long chat with Claude about how an old payment module works, a backend developer wants something clearer than paragraphs to show the new hire starting on Monday. The Whimsical plugin in the Claude marketplace fits his case. According to its listing, the plugin turns ideas, conversations and code into visual explanations, editable diagrams and shared documents in Whimsical. Two of those inputs apply to him, since he has both the conversation and the module's code. With the plugin added to Claude and his Whimsical account connected, he can ask for a diagram of the module. The result is editable, so he can correct a label himself, and a shared document can hold the written explanation for his colleague.